**Q: If I tick a rule in hookify's configure prompt, that means "turn this on", correct?**

Not necessarily. Selecting a rule flips it. The configure command of Anthropic's hookify plugin has Claude read each selected rule's current state from its option label, then reverse it: an enabled rule becomes disabled, and a disabled rule becomes enabled. Ticking "warn-dangerous-rm (currently enabled)" therefore turns that rule off.

To make the change, Claude opens the rule file with the Read tool and uses the Edit tool on the `enabled` field, handling values both with and without quotes. Disabling uses this edit:

```
old_string: "enabled: true"
new_string: "enabled: false"
```

Enabling swaps the two strings, replacing `enabled: false` with `enabled: true`.